# Troubleshooting: a script moved from `claude -p` to the Claude Agent SDK acts differently

**Symptom.** A task that used to run through the Claude Code CLI with `claude -p` now runs through `query()` in the Python Agent SDK. Its behavior no longer matches, and the repository's CLAUDE.md, the file of persistent project instructions, seems to be ignored. The options look like this:

```python
options=ClaudeAgentOptions(
    setting_sources=["user"],
)
```

**First cause: no system prompt was chosen.** The two entry points have different defaults. `claude -p` uses the Claude Code system prompt unless told otherwise. The SDK, when `system_prompt` is absent (`systemPrompt` in TypeScript), falls back to a minimal prompt that supports tool calling and omits the rest, security and safety instructions included. That default is meant for thin tool-calling loops with no persona, where the user prompt carries all the behavior. Matching the CLI requires the `claude_code` preset, which is the CLI's own prompt with its tool usage, security and safety instructions.

**Second cause: the setting sources are incomplete.** Setting sources, and not the preset, decide which CLAUDE.md files load. `'project'` loads `CLAUDE.md` or `.claude/CLAUDE.md` from the working directory, while `'user'` loads `~/.claude/CLAUDE.md`. Default `query()` options turn on both, but an explicit list has to name each one that is needed, and this list names only `"user"`.

**Fix.**

```python
from claude_agent_sdk import ClaudeAgentOptions

options = ClaudeAgentOptions(
    system_prompt={"type": "preset", "preset": "claude_code"},
    setting_sources=["project", "user"],
)
```

Each line repairs one cause. Adding the preset alone would leave the project's CLAUDE.md unloaded, and adding `"project"` alone would leave the agent on the minimal prompt.